Giving an AI assistant one connection that reaches every mailbox a person uses is the stated purpose of a plugin in the Claude marketplace on claude.com. Its listing names four email services, Gmail, Outlook, Yahoo and iCloud, and adds any IMAP mailbox, saying that all of these accounts are connected at once. The plugin that makes this claim is called Mailopoly.